Anyone at a plant who has access to its Claude memory can read labor, burden and margin figures saved there, because they are held as plain text. People answering setup questions are told this by the `onboarding` skill before it asks for any rate. Anthropic's Claude for Manufacturing plugin names this exposure as a trade-off of its profile route, the alternative to keeping commercial rates in environment variables.